**Writing a token file that the Agent Proxy never reads half-finished**

Claude Code's self-hosted Agent Proxy should see only a complete credential value. On a Linux VM, the way to ensure that is to write the token to a temp file in `/etc/agent-proxy/secrets` and swap it in with a single `mv`:

```bash
umask 077
DIR=/etc/agent-proxy/secrets
read -rs -p 'Token: ' TOKEN
TMP=$(mktemp -p "$DIR")
printf 'Bearer %s' "$TOKEN" > "$TMP"
chown agent-proxy:agent-proxy "$TMP"
mv "$TMP" "$DIR/example-api-token"
```

These lines are excerpted from a script that also exits unless it's run in a terminal, and `read -rs` takes the token silently. The script is root-owned with mode 755 and lives at `/usr/local/sbin/save-agent-proxy-secret`.